A translation service that called Claude from Azure VMs with a managed identity is moving to Azure Kubernetes Service (AKS). Its developer expects an unfamiliar token layout and wonders whether the matching conditions need a redesign.

With Entra Workload Identity, the Microsoft Entra v2.0 token returned by the pod's `client_credentials` exchange has the same claim shape as on the managed identity path:

```json
{
  "iss": "https://login.microsoftonline.com/<TENANT_ID>/v2.0",
  "sub": "9f8e7d6c-1a2b-3c4d-5e6f-...",
  "aud": "<APP_ID>",
  "oid": "9f8e7d6c-1a2b-3c4d-5e6f-...",
  "tid": "<TENANT_ID>",
  "azp": "<IDENTITY_CLIENT_ID>",
  "ver": "2.0",
  "exp": 1775527120
}
```

Both `sub` and `oid` hold the managed identity's object ID. The `aud` claim is the client ID of the app registration representing the Claude API audience, and `tid` is the tenant ID. The `azp` claim is the managed identity's client ID, equal to `AZURE_CLIENT_ID`. The Anthropic federation rule in Workload Identity Federation matches against this token, which she can fetch and decode from inside a labeled pod.